**Questions and answers: installation, sharing and content scans for Claude API Plugins**

*Which installation preferences does the organization Plugins resource define?*
`PluginInstallationPreference` has four possible values. They are `"auto_install"`, `"available"`, `"not_available"` and `"required"`.

*What can an installation target be?*
Installation settings say which members an organization-owned Plugin is for. The type `PluginInstallationTarget` is either `PluginTargetOrganization` or `PluginTargetRBACGroup`, where RBAC stands for role-based access control.

*Does sharing use the same targets?*
It uses those two and one more. `PluginShareTarget` can be `PluginTargetOrganization`, `PluginTargetRBACGroup` or `PluginTargetOrganizationMember`. Shares are what the owner of a member-owned Plugin gives to every member of the organization, to an RBAC Group or to one member.

*What values does `PluginReach` take?*
There are three: `"contained"`, `"privileged"` and `"remote"`.

*Can a Plugin version be blocked from being served?*
Yes. A version that did not pass its content scan cannot be served. The Claude API reports this with the error code `scan_failed` and HTTP status 400, and the `plugin_version_id` field in `ScanFailedErrorDetails` names the version concerned.

*What happens while a content scan is still running?*
The error for that situation is `scan_pending`, with HTTP status 409. Its `ScanPendingErrorDetails` object gives the `plugin_version_id` of the version under scan. The instruction for callers is to retry once the scan finishes.